**I started a dream by mistake in the Claude API beta and it's still going. Archiving it is how I stop it, right?**

No, you want Cancel a Dream. A dream is an asynchronous job that produces a reorganized version of a memory store from past sessions, and canceling stops one that is `pending` or `running`. Archive a Dream applies to a dream that is `completed`, `failed` or `canceled`, and it hides that dream from the default list of dreams.

```
POST /v1/dreams/{dream_id}/cancel
POST /v1/dreams/{dream_id}/archive
```

So cancel the running dream first. Once its status is `canceled`, archive it if you no longer want it in the default list.